**The "set a reminder" tool**

"Set a reminder" is the custom tool that actually creates a reminder in the system in the reminder project of Claude Academy's "Building with the Claude API" course. The developer supplies it, as with any custom tool, so that Claude can call it. It is required because Claude, in this Claude API project, has no built-in mechanism for reminders and doesn't know how to set one by itself.